`GetMeetingAudioController()`, `GetMeetingVideoController()` and `GetMeetingChatController()` are methods on the Zoom Windows Meeting SDK's meeting service that return the audio, video and chat controllers. They should be called only after the status `MEETING_STATUS_INMEETING` has arrived. For that reason the example in the Zoom plugin for Claude (`anthropics/knowledge-work-plugins`) calls its helper `SetupControllers()` from that case of `onMeetingStatusChanged`:

```cpp
case MEETING_STATUS_INMEETING:
    std::cout << "[MEETING] IN MEETING - Controllers now available!" << std::endl;
    g_inMeeting = true;
    SetupControllers();  // NOW safe to get controllers
    break;
```